A kiosk developer has turned a Zoom video frame into a buffer of color values and now needs it on screen, right side up and stretched to fill the window.

The `video-sdk/windows` skill in the partner-built Zoom plugin (anthropics/knowledge-work-plugins) renders converted frames from the Zoom Video SDK for Windows with GDI. It fills a `BITMAPINFO` describing a 24-bit image, where the negative `biHeight` makes it top-down. `StretchDIBits` then scales the frame to the window's client rect, between `GetDC` and `ReleaseDC`.

```cpp
HDC hdc = GetDC(hwnd);

BITMAPINFO bmi = {};
bmi.bmiHeader.biSize = sizeof(BITMAPINFOHEADER);
bmi.bmiHeader.biWidth = width;
bmi.bmiHeader.biHeight = -height;  // Negative for top-down
bmi.bmiHeader.biPlanes = 1;
bmi.bmiHeader.biBitCount = 24;     // 24-bit RGB
bmi.bmiHeader.biCompression = BI_RGB;

RECT rect;
GetClientRect(hwnd, &rect);

StretchDIBits(hdc,
    0, 0, rect.right, rect.bottom,  // Destination
    0, 0, width, height,              // Source
    rgbBuffer, &bmi,
    DIB_RGB_COLORS, SRCCOPY);

ReleaseDC(hwnd, hdc);
```

The skill warns that manual rendering may show tearing or artifacts.